**Verifying the Gradle setup of a Kotlin MCP server**

To confirm that the Kotlin weather server project from the Model Context Protocol (MCP) tutorial is configured properly, run `./gradlew build`. The configuration under test sets the main class with `application { mainClass.set("MainKt") }`. It also applies the `application` plugin, `id("com.gradleup.shadow") version "8.3.9"`, `kotlin("plugin.serialization") version "2.3.20"` and `kotlin("jvm") version "2.3.20"`. All of these settings live in the project's `build.gradle.kts`, whose generated contents the tutorial replaces after project creation.